Getting a prepared prompt into Claude Code's input box through a `claude-cli://` deep link takes three precautions. URL-encode the text, for example with `encodeURIComponent`. Write each line break as `%0A`. Stay within the limit of 5,000 characters. The encoded result becomes the value of the link's `q` parameter:

```text
claude-cli://open?q=Check%20recent%20deploys
```